**Q: I have a few thousand research prompts to run through Claude as a batch. Can they search the web, and do the searches cost a different amount there?**

They can search. The web search tool may be included in requests you submit to the Message Batches API, so batched prompts can draw on current web content.

The search charge does not change in a batch. A web search call made through the Message Batches API is priced identically to one made in a regular Messages API request, which on the Claude API is $10 USD per 1,000 searches. When you estimate the job's cost, use that same per-search rate and add token costs separately, since searches are charged on top of token usage.